**Q: I'm working through the Claude Cookbook's PTC notebook and every tool call says "Caller: model (direct)". What is that telling me?**

That label means the model invoked the tool itself. In the regular tool calling run of the Programmatic Tool Calling (PTC) tutorial, published November 24, 2025 and using `claude-sonnet-4-6`, the Python response visualizer marks each tool call "Caller: model (direct)". It appears on all eight `get_expenses` calls and all six `get_custom_budget` calls against the mock expense API. The contrast is with PTC, where Claude writes code and that code calls the tools from within the Code Execution environment, without a round-trip through the model for each invocation.